**`bill_to: "self"`, the default billing policy**

`"self"` is the default value of `bill_to` inside the `billing_policy` parameter of the Claude API's beta Messages endpoint (`POST /v1/messages`). It bills your own organization, the one making the call, as usual. Sending it has the same effect as omitting `billing_policy` from the request body. The other accepted value is `"user_profile"`.

```json
{
  "billing_policy": {"type": "billing_policy", "bill_to": "self"}
}
```